The `org_limit` field holds the organization-level value for the limiter that a Claude workspace has overridden. The Rate Limits API includes it on each item of `limits[]` in the default response from `/v1/organizations/workspaces/{workspace_id}/rate_limits`, right beside the workspace's own `value`. It is `null` if the organization has configured no limit for that limiter type. In this limiter from Anthropic's example, the workspace's input token rate is 500000 and the organization's is 10000000:

```json
{
  "type": "input_tokens_per_minute",
  "value": 500000,
  "org_limit": 10000000,
  "source": { "type": "workspace" }
}
```